**Free wins and tradeoffs: the two kinds of cost lever on Claude Platform**

Claude Platform's cost levers fall into two groups. Free wins reduce spend and leave quality untouched: prompt caching, token hygiene (trimming unneeded tokens), a prompt audit against the model in use, and batch processing. Tradeoffs exchange cost for intelligence: model choice, effort, output caps and session budgets, an elapsed-time clock, and multimodel architectures. On the cost-to-intelligence frontier, free wins move a workload toward the frontier, and only tradeoffs move it along the frontier. A workspace spend limit serves as the backstop for both groups.